**Can I skip coding the agent loop entirely?**

*Building an agent with Claude. I'd rather spend my time elsewhere.*

Yes, on two of the three build paths. The agent loop is the repeating cycle that carries an agent through a task, and the Messages API is the only path that has you write it.

The Claude Agent SDK provides the loop, along with tool execution, in a process you operate. Claude Managed Agents goes further: Anthropic hosts the loop, tool execution and the runtime for you. Pick between those two by whether you want to operate the process yourself. Writing the loop on the Messages API remains the route with the most control.